"AI Capabilities and Limitations" is a course on Claude Academy, the learning site at academy.claude.com. Its lessons are organized around four topics, Next Token Prediction, Knowledge, Working Memory and Steerability, with introductory lessons before them and concluding lessons after them. The course ends with a Course Quiz and a completion badge.